**Admin API with curl: is the auth header all I need?**

*I'm poking at Anthropic's Admin API from the terminal with no SDK. I've got my bearer token header. Anything else?*

Add an `anthropic-version` header, and send it on every request you make with curl. `2026-10-21` is one example value. This call fetches your organization's info using an `org:admin` OAuth token:

```bash
curl https://api.anthropic.com/v1/organizations/me \
  -H "authorization: Bearer $ANTHROPIC_AUTH_TOKEN" \
  -H "anthropic-version: 2026-10-21"
```

The version you pick affects what comes back. On `2026-10-21`, several Admin API responses drop older fields in favor of new ones; for instance, API key responses carry `scope` where they used to carry `workspace_id`.